**Camera mode in the Zoom Apps SDK Layers API**

Anthropic's knowledge-work-plugins repository on GitHub contains a partner-built Zoom plugin, at partner-built/zoom-plugin, for planning, building and debugging Zoom integrations. Its zoom-apps-sdk skill includes an example guide to camera mode, a feature of the Layers API in the Zoom Apps SDK. Camera mode overlays graphics on the user's own camera feed. The guide names three uses for it: virtual camera effects, branded frames and interactive overlays.

Scope is what separates camera mode from immersive mode. Immersive mode controls the entire meeting view. Camera mode changes only one person's camera feed, and the other participants see the overlay on that person's video.

Two calls mark the start and end of a camera mode session:

```javascript
await zoomSdk.runRenderingContext({ view: 'camera' });
// ...drawing happens here...
await zoomSdk.closeRenderingContext();
```

Between those calls, the app supplies its graphics. The guide's image examples are painted on an HTML canvas and handed to `zoomSdk.drawImage` through the `imageData` field. Transparency keeps the person visible: the sample branded frame clears a 1280x720 canvas with `clearRect`, which leaves the center see-through so that the camera shows through, and then adds a semi-transparent bar along the bottom and a border around the edge. A second sample, a name tag, uses a small 300 by 80 canvas and is positioned by coordinates, at `x: 20, y: 620`.